The Compliance API's Activity Feed logs who did what and when, covering resource events such as authentication, chat creation, file uploads, and project changes. Prompt text and model responses are not part of it. For Claude Console workloads and Claude API workloads authenticated with an API key, the Compliance API exposes no message content, with a single exception: flagged messages that the Safety Cases API returns.